**Question:** I need a report on a topic I barely know, pulling from dozens of articles with lots of citations. Since Claude in Chrome can browse, that's the tool for it, right?

**Answer:** The Claude apps are the better pick here. Two features of your task point that way. First, it's exploratory: you don't know exactly where to look and need Claude to discover relevant sources. Second, it involves complex synthesis across many sources, the category that covers reports drawing on dozens of articles and academic research requiring extensive citations. Claude in Chrome, the browser extension for paid plans, is suited to more targeted work, such as acting on a specific website or collecting information behind your login.